**I saw "1.25x" next to prompt caching. So Claude charges a 25% surcharge on my whole conversation every turn?**

No, the 1.25x cache-write rate covers only what is new in each turn. The repeated part of the request, called the prefix, is billed at the cache-read rate instead of the input price. That rate differs by model and comes to a tenth of the input price or less. Suppose a turn has a long history plus one new tool result. The history is read from the cache at the low rate, and only the tool result pays 1.25x. The full conversation is still resent to the Claude API on each turn, but the cached prefix also processes faster.